Code can run on your own computer while you talk to Claude Code from a phone or from claude.ai. An ordinary local session doesn't allow this: whether launched in a terminal, an IDE, or the Desktop app set to **Local**, its chat stays where it was launched. The variant that adds claude.ai and the Claude mobile app as chat surfaces can begin in the terminal, the VS Code extension, the Desktop app, or on your phone or browser. It is called a local session with Remote Control.